**Guide to reading `details` in Claude Tag API errors**

Several errors from the beta Claude Tag API carry a `details` field that names the item involved. The field to read depends on the error code.

**If the code is `domain_already_exists` (HTTP 409), read `domain_id`.** Another Bundle Domain of the same Bundle already has the same `match` and `action`. The details identify that other Bundle Domain with an identifier that starts with `apr_`.

```json
{ "domain_id": "apr_...", "error_code": "domain_already_exists" }
```

**If the code is `slack_channel_set_up_environment_not_found` (HTTP 404), read `slack_channel_id`.** The request had already set the Slack channel up when `settings.environment_id` turned out to name no Environment within the organization's reach. The channel remains set up with every setting unset, and its identifier starts with `slch_`.

```json
{
  "error_code": "slack_channel_set_up_environment_not_found",
  "slack_channel_id": "slch_..."
}
```

**If the code is `repository_renamed` (HTTP 400), read `current_names`.** The request added an entry that is a former name of a repository available to the organization. `BetaRepositoryRenamedErrorDetails` maps every such entry, as it was sent, to the repository's current entry.

**If the code is `repository_read_only` (HTTP 400), read `repositories`.** The request left out `read_only_repositories` while adding an entry to `repositories` that would raise read-only access the Bundle grants. `BetaRepositoryReadOnlyErrorDetails` lists those entries as sent, keeping the order of the request.

The first two errors return a single identifier with a recognizable prefix. The repository errors echo back what the caller sent, one as a map and the other as an array.